**Token counts of the budget-check response**

The budget-check response in the Claude Cookbook tutorial on Programmatic Tool Calling (PTC), published November 24, 2025, is the Claude API turn in which `claude-sonnet-4-6` requested six `get_custom_budget` lookups. It belongs to the Python tutorial's regular tool calling run, where the model invokes tools directly. That response used 51,744 input tokens and produced only 290 output tokens, for a total of 52,034. Input stayed at about the same level afterward: the next response, the text analysis of travel expenses, used 52,533 input tokens.